A missing ID doesn't leave a classic claude.ai project untaggable. The project tag endpoints (beta) can't be called for a project whose ID the developer was unable to obtain, but the tag can be applied by hand. The person who does it must be able to edit the project, and the place to do it is claude.ai.